Three of the four dashboards that Mei shows inside her analytics tool's panel in Claude appear correctly. The fourth never does. She had pasted its address straight from the browser bar: `https://reports.example.com/weekly/`.

Mei's panel is the view of an MCP App, and the addresses it frames go in `_meta.ui.csp.frameDomains` on the view's `ui://` resource. An entry there is an origin only, so it must have no path and no trailing slash. The correct entry is `https://reports.example.com`.

The pattern of one missing site fits how Claude handles a badly formed entry: an entry in any unaccepted form counts as undeclared, while the remaining entries still apply. The same rule would catch an internationalized host name typed with its non-Latin or accented characters. Such a name must be written in its `xn--` form.